**After a long run, Claude Fable 5's messages read like private shorthand**

*Lots of tool calls, big working context, and the reply is all arrows and internals. Anyone else seen this?*

Yes, it can happen in extended or agentic conversations with Claude Fable 5, such as those with many tool calls and a large working context. The hard-to-follow text takes several forms: dense chains of arrows used as shorthand, implementation detail that goes too deep, mentions of thinking you were never shown, and phrasing that is more technical than it should be. The mitigation is a communication-style addendum, a passage in your prompt describing how to write for the user. It should tell the model that the final summary is for someone who saw none of the work, so it needs full sentences with the outcome first.